**Error names is_error, but I only use status**

*Confused. The Claude Messages API says ``content cannot be empty if `is_error` is true``, and my block has no `is_error` at all, just `status: "failed"`. Wrong message?*

It's the right message. The rule covers both ways of marking a failure: a `tool_result` with `status: "failed"` and one with `is_error: true`. Either kind gets this 400 error when `content` is missing or empty. Don't add `is_error`, since it can't share a block with `status`. Fill `content` with what failed:

```json
{
  "type": "tool_result",
  "tool_use_id": "<id of the tool_use block>",
  "status": "failed",
  "content": [{"type": "text", "text": "Import stopped: row 88 has no date."}]
}
```